A recipe app shows short cooking tips on a phone screen, and Wanjiru wants a hard ceiling on how much text Claude can produce for each one. So far she has been trimming long replies in her own code after they arrive.

The Claude Messages API has a body parameter for this: `max_tokens` on `POST /v1/messages`. It is a number, with a minimum of 0, that sets the maximum number of tokens to generate before stopping.

```json
{
  "max_tokens": 200,
  "messages": [{"role": "user", "content": "One tip for crisp roast potatoes."}]
}
```

This excerpt shows only the two relevant fields of the request body. The value is an upper bound and not a target, so the model may stop before it reaches 200 tokens. The highest value allowed also differs from model to model, which Wanjiru should check if she later raises the number for a long-form feature.